Teams that track work in Linear, Asana, monday.com, ClickUp or Atlassian (Jira/Confluence) will find an included MCP server for their tool in Anthropic's product-management plugin (anthropics/knowledge-work-plugins). Those on Shortcut or Basecamp will see their tool named among the other options, not among the included servers. All of these fall under the project tracker category, which the plugin's files write as `~~project tracker`.